A game developer renders his scenes as RGB images and wants to stream them into a Zoom session from a Windows app. Before writing any sending code, he needs to know what pixel format and sizes are accepted.

According to the "Send Raw Video" example in the Zoom plugin of Anthropic's knowledge-work-plugins repository, raw video sent through the Zoom Video SDK on Windows must be YUV420 (I420) planar, meaning brightness and color are held in separate planes. The color space is YUV, not RGB, so his rendered images have to be converted first. The supported resolutions are 90p, 180p, 360p, 720p and 1080p, and the frame rate goes up to 30 fps. A game running faster than that would need to send no more than 30 frames each second.